**Where dimensions and tolerances come from in an estimating model**

The `rfq-to-quote` skill in Anthropic's Claude for Manufacturing plugin holds to one rule across the paths of its design step (step 7): tolerances are read, never inferred. Gaps are recorded on `unreadables`, the estimate's list of values that could not be read. The rule looks different depending on what the customer sent.

On Path B, Claude adapts the model of a different part that the plant has on file. Although the geometry starts from that part, each feature and tolerance on the estimate is read from the customer's own drawing and cites its view and zone, and nothing is carried over from the prior part's drawing. Stock, datums, setups and operations, questions and cost-down ideas are handled just as in C2, the build from a drawing.

Path A has written specifications and no drawing. The build matches C2, but every dimension and tolerance is marked `reading_basis: from_text`, with a `source_ref` pointing to the file and the line or paragraph. A dimension absent from the text goes on `unreadables` and becomes a question to the customer, and a feature that cannot be built without it is left unbuilt. An absent tolerance stays null on `unreadables`. The plant's usual tolerance is not applied, since without a drawing there is no general note to apply. Datums the build needs are `inferred` and shown to the estimator at Gate 3, and the estimate records `origin: built_from_text` and `drawing_revision_priced_to: null`.

Path C1, a STEP file with no drawing, reads no tolerances at all. Every feature's `tolerance` is null with `reading_basis: unreadable_flagged`. Claude takes no tolerance from nominal geometry or from what is typical; the request for a drawing or tolerance spec goes back to the customer through intake.